**I'm new to end-to-end testing and my app has none yet. How would I get Claude started on it with Kane CLI Agent Tests?**

Ask for setup, which is the job of the `scaffold-agent-tests` skill in the Kane CLI Agent Tests plugin from the Claude marketplace. The skill's description gives this example request:

```
set up agent tests for this app
```

It is meant to be used only when the user asks to set up, scaffold, plan or write agent tests, end-to-end tests or Kane tests for the app in the current repository. The skill begins by reading the repo. According to the plugin's listing, Claude proposes what to test and writes the tests that you approve.